Permission names such as `messages.create` and `files.get` follow the short form `resource.verb` used for `claude.googleapis.com`, the IAM service of Claude Models on Google Cloud (Anthropic managed). In total, 74 permissions authorize 118 routes. Those whose verb is `get` or `list` are the read-only permissions. A route having a permission does not guarantee access to it, since some routes might not be available to a particular organization.